**Q: Claude Tag failed to post a message in Slack and gave a loosely worded explanation about guests and a missing permission. It doesn't match any standard error text I can find. Is it the `users:read` problem?**

It may well be. When the missing `users:read` Slack permission stops Claude while it is posting a message rather than replying, there is no fixed message, and Claude describes the problem in its own words. The underlying error it relays reads:

> message not delivered: Claude can't check this channel for guests because the Slack app is missing a permission (users:read); a workspace admin must reinstall Claude to grant it.

If that matches, a Slack workspace admin re-approves the app from Claude for Slack (https://claude.com/claude-for-slack) without uninstalling it first.